# Exercise: a model-comparison harness in Python on Claude Platform on AWS

**Task.** Send one prompt to the highest-numbered model of each family on Claude Platform on AWS, using the beta `AnthropicAWS` client with region and workspace ID set in the environment.

**Solution.**

```python
from anthropic import AnthropicAWS

client = AnthropicAWS()

for model in ["claude-fable-5-2", "claude-opus-5-6",
              "claude-sonnet-5-6", "claude-haiku-5-5"]:
    message = client.messages.create(
        model=model,
        max_tokens=1024,
        messages=[{"role": "user", "content": "Hello!"}],
    )
    print(message)
```

The loop includes Claude Opus 5.6. If your organization has a Zero Data Retention (ZDR) arrangement, verify that it applies to that model before running the script.

**Extension 1: more candidates.** The other available models are Claude Fable 5.1 and 5 (`claude-fable-5-1`, `claude-fable-5`), Claude Opus 5.5, 5, 4.8, 4.7 and 4.6 (`claude-opus-5-5`, `claude-opus-5`, `claude-opus-4-8`, `claude-opus-4-7`, `claude-opus-4-6`), Claude Sonnet 5.5, 5 and 4.6 (`claude-sonnet-5-5`, `claude-sonnet-5`, `claude-sonnet-4-6`), and Claude Haiku 4.5 (`claude-haiku-4-5`). Claude Opus 4.5 (`claude-opus-4-5`) is offered but deprecated.

**Extension 2: keeping the list current.** A newly launched model can typically be added on the day of its first-party Claude API release. For removals, consult the first-party deprecation and retirement dates, since this platform shares that lifecycle schedule.

**Extension 3: varying settings.** Adaptive thinking and the effort parameter take the parameters you know from the Claude API. Extended thinking does too, though only on models that support it. For a long shared prompt, prompt caching can hold tools, system prompts and message history to cut latency and cost, using the 5-minute TTL, the 1-hour TTL or automatic caching.